**`created_by` on an Amazon Bedrock memory store**

`created_by` is an object in Anthropic's example response for the beta Retrieve a Memory Store endpoint on Amazon Bedrock, which returns a Managed Agents memory store, a named container for agent memories. In that example it identifies an AWS IAM role through three fields: `type`, set to `"role_actor"`, an `arn`, and a `role_id`.

```json
"created_by": {
  "arn": "arn:aws:iam::111122223333:role/ExampleRole",
  "role_id": "AROAEXAMPLEID",
  "type": "role_actor"
}
```